A Managed Agents agent created without an effort level still comes back with one, because the Claude API fills in the default for the chosen model at the time the agent is saved. The value states how hard Claude works per inference call and appears in object form, for example `{"type": "xhigh"}`, with `low`, `medium`, `high` and `max` as the other possible types. Look for it at `model.effort` in the response of the beta Create Agent endpoint, `POST /v1/agents`, which requires the `managed-agents-2026-04-01` beta header.